**Which prices apply to an eval on Bedrock or Vertex**

The dollars for a full Claude eval run are tokens times per-token prices, and the right prices depend on where the app calls Claude. First-party pricing is the set that Anthropic lists for its own API. An app that reaches Claude through Bedrock, Vertex or some other provider can't assume those numbers hold. Its cost estimate should be built from the provider's own rate card.